**Claude Opus 5.6 is a Covered Model**

Claude Opus 5.6 belongs to the Covered Models, and on Amazon Bedrock that status brings a rule: 30-day data retention is required, except for accounts that qualify for zero data retention. Qualification is something to raise with your account team. For customers who need zero data retention, the advice is to hold at Claude Opus 5.5 in the meantime and adopt Opus 5.6 only once the AWS or Anthropic account team has confirmed the account.